**Q: Can I paste the samples from "Run the SDK worker inside the sandbox" straight into my per-session containers? The backend is a self-hosted Claude Managed Agents server.**

Not unchanged. Those samples read the environment key, and a production session container on a self-hosted server shouldn't have that key. `ANTHROPIC_ENVIRONMENT_KEY` is accepted for every session in the environment, while the container serves just one.

In this setup the container receives the work item's secret, a credential valid for that session alone, in a file whose path is in `ANTHROPIC_WORK_SECRET_FILE`. Because the samples expect the environment key, they don't work as they are and need adapting. Build the adapted worker on the latest SDK version too.